The close-month skill in Anthropic's Small Business plugin sets limits on what Claude says after a run. First comes one line stating that the month is closed, the forecast refreshed and the packet published. Claude is then to offer the single most relevant next step, with at most two others nearby. The cap is three offers, and an offer that the owner declined earlier in the session is never repeated.